A Claude API client on Priority Tier can monitor its Priority Tier input and output tokens separately. For each kind, it can read the maximum for any rate limit period, the amount left rounded to the nearest thousand, and the full replenishment time in RFC 3339 format. These values come from response headers that are for Priority Tier only:

```
anthropic-priority-input-tokens-limit
anthropic-priority-input-tokens-remaining
anthropic-priority-input-tokens-reset
anthropic-priority-output-tokens-limit
anthropic-priority-output-tokens-remaining
anthropic-priority-output-tokens-reset
```